A product manager at a publishing company, Ingrid, is scoping an agent that would read through several hundred archived manuscripts. Her director asks whether work of that size is something Anthropic has said its tools are meant for.

In its September 29, 2025 announcement of context management on the Claude Developer Platform, Anthropic called Claude Sonnet 4.5 "the best model in the world for building agents." That is Anthropic's own claim as of that date. Context management refers to two features: context editing, which clears stale tool calls and results, and the memory tool, which stores information in files outside the context window.

Anthropic said these features open up new possibilities for long-running agents and gave three examples: processing entire codebases, analyzing hundreds of documents, and maintaining extensive tool interaction histories. Ingrid's manuscript project resembles the second.